Leila builds an internal token report for a legal-drafting tool with very long conversations. She records only the top-level input and output counts from each response, and wants to know whether they also cover the step where the server summarizes old context.

They do not. In a beta Messages API response (`POST /v1/messages`), that step is called compaction, and it appears as an entry of type `compaction` in the per-iteration breakdown `usage.iterations`. The tokens of a `compaction` entry are not included in the top-level `usage` fields such as `input_tokens` and `output_tokens`. To track them she reads them separately, here in Python on the parsed JSON:

```python
compactions = [e for e in response["usage"].get("iterations") or []
               if e["type"] == "compaction"]
extra_in = sum(e["input_tokens"] for e in compactions)
extra_out = sum(e["output_tokens"] for e in compactions)
```

These figures describe the summarizing request, not the size of the context it closed.